**Q: I have a nagging feeling that a chunk of my ad budget goes nowhere. Can Opus Growth tell me where the money is leaking?**

Its Claude marketplace listing says it can. Under the heading "Finds wasted spend", Opus Growth is described as naming the search terms in Google Ads and Microsoft Advertising, and the campaigns, that spend money without producing sales. It then prepares a pause preview, meaning a proposed pause laid out for the user to look over. The search-term part of this feature is stated for those two platforms, Google Ads and Microsoft Advertising, and the test for waste is spending with no sales attached.